**Why the court's location matters in a copyright comparison**

Comparing two works for copyright purposes starts with knowing the circuit, since no single US test governs. A matter in the Ninth Circuit falls under the extrinsic / intrinsic approach of *Krofft* and *Swirsky*, while one in the Second Circuit is judged by the ordinary-observer standard. Variations also exist in the Fourth, Seventh and Eleventh Circuits. For that reason, Anthropic's `/ip-legal:infringement-triage` skill in the claude-for-legal repository instructs Claude to identify the governing substantial-similarity test as a flag in its copyright triage.